The Model Builder plugin for Claude, which builds financial models live in Excel, includes six skills and one further component. The skills are `3-statement-model`, `audit-xls`, `comps-analysis`, `dcf-model`, `lbo-model` and `xlsx-author`. The further component is named `model-builder`, and it appears apart from the six skills in the "What's included" list on the plugin's Claude marketplace page.